Eligibility for zero data retention does not imply eligibility for HIPAA, and a `/v1/messages` call with `display: "titles"` shows the gap. Such a call qualifies for zero data retention, subject to restrictions on Covered Models, yet it falls outside HIPAA eligibility. The setting requests thinking titles, the Claude Messages API beta that reports Claude's current work in one-line updates during reasoning. Sending its header, `thinking-display-titles-2026-12-01`, from a HIPAA-enabled organization produces a 400 error.